# How to Add the Scientific Problem Selection Skill for a Team or Enterprise Organization

This procedure is for Organization Owners on a Team or Enterprise plan who want to provide the Scientific Problem Selection skill in Claude.ai. The skill is a workflow for choosing and refining research problems. It is designed for scientists and engineers in any domain of research and at any career stage, so it can serve an organization whose researchers differ in field and seniority.

In Claude.ai the skill arrives as a ZIP file that is downloaded and then uploaded. Claude Code offers the same skill by a different route, through plugin commands, and the steps below cover only Claude.ai.

## Step 1: Get the file

Download the ZIP for the scientific-problem-selection skill.

## Step 2: Check two switches

1. Open Organization settings.
2. Search for "Skills".
3. Click the first result.
4. Confirm that the switch for skills is turned on.
5. Confirm that the switch for code execution is turned on as well.

Both switches need to be on, and the check comes before the upload. If either one is off, turn it on before continuing.

## Step 3: Upload the skill

1. Open your organization's skills and plugins.
2. Select the add button at the top.
3. Upload the skill zip file that you downloaded in Step 1.

Note that two separate places are involved. The switches are found through the "Skills" search in Organization settings, while the upload itself happens in the organization's skills and plugins.